Deprecated status in the Model Context Protocol (MCP) specification has no automatic expiry. When a feature's minimum deprecation window ends, Core Maintainers gain the option to remove it while preparing a release, but the Feature Lifecycle and Deprecation policy states that a feature may remain Deprecated indefinitely. The usual expectations still apply for as long as it does: new implementations should not adopt the feature, and existing implementations should migrate before the earliest removal date.